**`client.UserProfiles.ActionURLs.New` (Go)**

`client.UserProfiles.ActionURLs.New` creates an action URL for a user profile. It is the only method that the Anthropic Go SDK (anthropic-sdk-go) places on `ActionURLs`, the group nested under `UserProfiles`. The arguments are a context, the `userProfileID` string and an `anthropic.UserProfileActionURLNewParams` value. The method calls POST /v1/user_profiles/{user_profile_id}/action_urls and returns `*anthropic.UserProfileActionURL` together with an `error`.

```go
// userProfileID is a string;
// params is an anthropic.UserProfileActionURLNewParams
actionURL, err := client.UserProfiles.ActionURLs.New(ctx, userProfileID, params)
```